After losing a late-arriving event, a developer at a hotel-booking service patched the company's full-feed Compliance API poller to step back a few minutes on each run. That guess is too short for Security posture activities (`org_security_control_attestation_updated`), which record changes to people's attestations about security controls and can become queryable late with a past `created_at`.

Two re-reads of `GET /v1/compliance/activities` belong in the integration:

- **Every run:** set `created_at.gte` to 4 hours before now, in UTC and URL-encoded. Run as often as alerts need, for example every 5 minutes.
- **Once a day:** run the same loop with a 15-day window. It catches an activity that becomes queryable up to 14 days after its `created_at`, plus anything missed when runs fail or stop for longer than 4 hours.

Both deduplicate on `id`. Within a run, keep the filters and `order=asc` fixed, passing `last_id` as `after_id` until `has_more` is false.